An architect at an insurance-software vendor maintains products written long ago. Most of their functions cannot be called by other programs, and his estimate for fixing that is about a year. He is looking for a case where similar work went faster.

Salesforce's episode of Office Hours with Boris Cherny on claude.com reports one. According to the episode, Salesforce reached 80 to 90% API coverage across its decades-old products in months instead of a year. An API is the interface through which other programs use a product. The guests are Muralidhar Krishnaprasad, Salesforce's President and CTO, and Richard Pack, a Distinguished Architect there. In the same episode they explain how thousands of Salesforce engineers now run teams of agents with Claude Code.